Handling a refusal on the Claude API starts with `stop_reason`, which should be checked before the content is read. A value of `refusal` means a safety classifier declined the request, possibly partway through the answer. In that case the app discards whatever partial output arrived. It then shows the user the `explanation` from `stop_details`, or a message of its own. A custom message covers the case where `explanation` is `null`.